**Why did the `resumption` field disappear from the response?**

After several paused responses that each carried a token, a developer sees one whose `stop_details` has no `resumption` field. That is expected at stops such as `tool_use` and `end_turn` on the Claude API. A paused response that can be continued looks different:

```json
"stop_details": {
  "type": "max_tokens",
  "resumption": { "type": "available", "token": "Er0BCkYIBxgC..." }
}
```

Whenever a token of type `available` is missing, the application has nothing to send back, so it stops making resuming requests and inspects `stop_reason`. This rule belongs to Resumable Messages, the beta enabled with the `resumption-2026-10-08` header.